Dmitri, a QA engineer at a streaming company, has been handed two interface documents and told to turn them into tests. One is a long, complicated OpenAPI file, and the other is an AsyncAPI 3.x file. The Swagger Contract Testing plugin in the Claude marketplace has a skill for each. The openapi-parser skill parses complex OpenAPI specs, and the asyncapi-parser skill parses AsyncAPI 3.x specs. Both generate Drift test cases from what they parse; Drift is the command-line tool the plugin uses to verify APIs against their specifications. The two skills are meant for moments when a user wants to generate, write or scaffold Drift tests from a spec, so Dmitri picks whichever matches the format of each document.